Ingrid, a medicinal chemist, has a target sequence and a handful of candidate compounds. Looking up records is not enough: she needs predictions, similarity searches, and pictures to show her team.

Besides databases, the ToolUniverse integration gives Claude AI models and scientific workflow tools. AlphaFold is there for protein structure prediction and BLAST for sequence similarity searching. ADMET-AI supplies drug property prediction models, ChemTools supplies chemical informatics utilities, and visualization tools handle molecular and data visualization.

She downloads the Claude Desktop App and installs ToolUniverse, which is offered as a desktop extension, from inside it. She can then ask Claude to search for sequences similar to her target, predict properties of the compounds, and visualize the molecules. For the third-party services it integrates, ToolUniverse bears no responsibility for accuracy, completeness, or continued availability.